`pdf_width`/`pdf_height` and `image_width`/`image_height` are the two pairs of page dimension keys that can appear in `fields.json`, the pdf skill's description of a non-fillable form in FORMS.md (anthropics/skills repository). The pair chosen signals the coordinate system. The `pdf_` keys mean PDF coordinates, used in Approach A with values taken directly from `form_structure.json`. The `image_` keys mean image pixel coordinates, used in Approach B with the refined values from zoom analysis.

```json
{"page_number": 1, "pdf_width": 612, "pdf_height": 792}
```

```json
{"page_number": 1, "image_width": 1700, "image_height": 2200}
```